Before looking up any transaction, the TRES Transaction Story skill (`tres-tx-story`, part of the TRES Finance plugin for Claude Code) has Claude confirm that the session is valid. Step 1, labelled Authenticate, does this with a single call that takes no arguments, `get_viewer`. That call and all later ones in the skill are sent to `https://ai.tres.finance/mcp`, the address of the `TRES Finance MCP` server.